**`tool_change` events and related additions in C# SDK 12.39.0 and 12.40.0**

`tool_change` events entered the Anthropic C# SDK in version 12.39.0 (2026-07-24), together with blocks for tool addition and tool removal. That version also expanded the client-side fallback credit token types and added a default option for server-side fallbacks. Two weeks later, version 12.40.0 (2026-08-07) added this beta:

```text
mid-conversation-tool-changes-2026-07-01
```